A climbing gym's newsletter script has just been moved to the company's Google Cloud account, yet the credential check still names the old login. The developer works with the `ant` CLI and wants Claude Models on Google Cloud (Anthropic managed), the Claude API that Anthropic runs behind Google credentials.

When `ant auth status` shows something other than `Google Cloud`, an older setting may be outranking the Google Cloud configuration. Three variables do this, `ANTHROPIC_API_KEY`, `ANTHROPIC_AUTH_TOKEN` and `ANTHROPIC_PROFILE`, and so do three flags, `--profile`, `--api-key-stdin` and `--auth-token-stdin`. Any one of them is enough to win.

```bash
unset ANTHROPIC_API_KEY ANTHROPIC_AUTH_TOKEN ANTHROPIC_PROFILE
ant auth status
```

The developer then deletes those flags from the script's `ant` commands. Anthropic's Workload Identity Federation variables, such as `ANTHROPIC_FEDERATION_RULE_ID`, also outrank the Google Cloud settings and need clearing. `ant` itself should be the latest release, 1.43.0 or later.